**Q: Is there special syntax for creating an artifact in Claude Code?**

Plain language does it. An artifact is a live page published from your session to a private URL on claude.ai. Claude may publish one unprompted when the output suits a page, or you can request one by naming the feature or describing the visual output you want. Two prompts that work:

```text
Make an artifact that walks through this PR with the diff annotated inline.
```

```text
Build a dashboard artifact of last week's deploy failures by service and keep it updated as you investigate.
```

Anything easier to see than to read, such as a chart or options to compare, is a good candidate. You need a Pro, Max, Ultra, Team, or Enterprise plan, and other availability requirements apply.